Tomasz, a data journalist, wants his browser agent to read a value that a page keeps in a script variable. His first draft of the snippet ends with `return`, out of habit from writing functions.

For the `javascript_exec` action in the Claude Messages API browser toolset (input type `BrowserJavaScriptExecInput`), that habit is wrong. The action runs JavaScript inside the page context, where the code can reach the DOM, `window` and the page's own variables. What comes back is the value of the last expression. The API reference is direct about it: "Write the expression you want evaluated — do NOT use `return`." So Tomasz deletes the keyword and lets the expression he cares about stand as the final thing in the code, since that is the value handed back.